**Check out the code, then run the review**

Before any security analysis, the code is checked out at the pull request's head SHA, falling back to `github.sha`, with a fetch depth of 2:

```yaml
      - uses: actions/checkout@v4
        with:
          ref: ${{ github.event.pull_request.head.sha || github.sha }}
          fetch-depth: 2
```

After that comes the review step, which enables comments and supplies the key from a repository secret:

```yaml
      - uses: anthropics/claude-code-security-review@main
        with:
          comment-pr: true
          claude-api-key: ${{ secrets.CLAUDE_API_KEY }}
```

This order is the one given in the Quick Start for Anthropic's claude-code-security-review GitHub Action.